**Q: I'd like people to click something in my Zoom Team Chat bot's message and have my backend hear about it. Which component does that?**

Use the `actions` component. The Zoom plugin's message card reference describes it as clickable buttons that trigger webhooks. The buttons go in an `items` array, and each one has three properties: `text` is the label, `value` is the button's value, and `style` sets its appearance.

```javascript
{
  "type": "actions",
  "items": [
    { "text": "Approve", "value": "approve", "style": "Primary" },
    { "text": "Reject", "value": "reject", "style": "Danger" }
  ]
}
```

This object goes into the `body` array of the message card. The same reference lists limits of 5 buttons per message and 40 characters of button text.